A bakery owner finished his order-form app last week and now wants it online, but he has forgotten which shortcut to type in Claude Code. He knows what he wants done and could say it in a sentence.

With the Lovable plugin for Claude Code, a sentence is enough. Slash commands such as `/lovable:build` and `/lovable:db` are one way to use the plugin, and natural-language requests are another. He can type "deploy my Lovable project", and the plugin's tools handle it, asking him to confirm before publishing to a public URL. The same approach works for the data side: "check the database status for my app" gets handled by the plugin's tools without his recalling that status checks also belong to `/lovable:db`.